# Troubleshooting: a Claude Code allow rule has no effect

**Symptom:** You added an allow rule, yet Claude Code still prompts for the action or blocks it.

**Cause 1: a deny rule matches in another scope.** Claude Code evaluates deny rules from every settings scope ahead of allow rules. An allow in your user settings loses to a deny in project settings, and an allow in project settings loses to a deny in user settings. Check each file for a matching deny.

**Cause 2: the local settings file looks repository-supplied.** Allow rules and additional directories in `.claude/settings.local.json` normally apply with no workspace trust step, since the file is yours. If git tracks the file, or `.claude` is a symlink, Claude Code holds its rules until you trust the folder through the trust dialog.

**Cause 3: the ownership check hasn't run.** Claude Code uses git to tell your own file from a repository-supplied one, and it runs git only in a trusted folder. That means you accepted the dialog for the folder, or for a parent directory whose trust extends to it, or you are in a `-p` or SDK session, which counts as accepted. Until then the rules are held like project settings. After the check, an untracked file, or one outside any git repository, takes effect even though that exact folder was never trusted.

**Exception to cause 3:** In your configuration home, Claude Code applies `.claude/settings.local.json` immediately without running git. The configuration home is your home directory, or a directory whose `.claude` subdirectory is set as `CLAUDE_CONFIG_DIR`. When that `CLAUDE_CONFIG_DIR` directory lies inside a git repository and Claude Code keeps your local settings at the repository root instead, the rules are held as they would be anywhere else.